Sailors using a marina's passage-planning chat sometimes get advice without the tide graph. The developer wrapped the call in error handling, expecting an exception whenever a graph goes missing, but nothing is ever caught.

No error is raised for this case. The app uses the MCP connector, which calls remote Model Context Protocol tools from the Messages API, with beta image support under the `mcp-client-2026-11-21` header. When the API leaves an image out of an `mcp_tool_result` block, the response continues. Both the developer and Claude get a `text` block in the image's place, saying that an image was left out.

The wording of that placeholder can change, so comparing it to a fixed phrase is unreliable. The sturdier test looks at each content block's `type`: if the graph tool's result holds no block of type `image`, the app can show its own "graph unavailable" notice.